A community theater's box-office assistant lets an agent reserve seats through a function in the theater's own software. The prototype reads the session's event stream in Claude Managed Agents (beta), checks `evaluated_permission` on each `agent.custom_tool_use` event, asks a staff member when the value is `ask`, and then reserves the seats. The developer wants to know whether that is enough for opening night.

It has three gaps. The loop doesn't recover from a dropped stream or a restart. It answers only custom tools, so confirmations for built-in or MCP tools get no reply. And if a call closes while the staff member is still deciding, for example after an interrupt or a denial from another client, the loop reserves the seats anyway.

For production code in Python, TypeScript, or Go, consider the SDK's tool runners, which reconnect for you. A developer who keeps the hand-written loop has to add reconnection to it.